# Handover memo: running the Security posture feed job

You are taking over the job that copies Security posture activities from the Claude Compliance API Activity Feed into our security information and event management (SIEM) system. These activities record changes to attestations, the statements people record about security controls.

**What is scheduled.** One paging loop runs on two timers, and only the look-back window differs.

| Timer | How often | Window read |
|---|---|---|
| Frequent run | As often as alerts need; ours is every 5 minutes | Last 4 hours |
| Daily re-read | Once a day | Last 15 days |

**Why the daily re-read exists.** It picks up an activity that turns queryable as much as 14 days after its `created_at`. It is also the safety net when frequent runs have been failing or switched off for over 4 hours, because the 4-hour window no longer reaches the start of such a gap.

**When a run errors out.** The job applies the Compliance API's error-handling retries to a failed request. If the request still fails, the job ends that run. The following run goes through its entire window from the beginning, so a single failure needs no manual repair.

**The timestamp to protect.** Each daily re-read that completes writes down the time it started. If the newest such time is more than a day old, the next daily re-read must count its 15 days back from that saved time, not from the present. Suppose the last saved start is `2026-11-18T03:00:00Z` and the job returns on November 21. The request then needs `created_at.gte=2026-11-03T03:00:00Z`.